A policy analyst preparing a briefing keeps hitting the same wall. Her director wants to know how likely certain events are, and also why a forecast puts the odds where it does. She works in Claude and wonders whether something she can add there deals with forecasts.

The Claude marketplace lists Mantic under the tagline "Explore judgemental forecasts". Going by its listing, Mantic helps users find forecasting questions, inspect probabilistic forecasts and their reasoning, explore curated dashboards, review historical forecasts, and examine cumulative probability distributions. The second item matches her director's question, because it covers the reasoning as well as the probabilities. Reviewing historical forecasts would let her look at earlier forecasts too.

To get it, she opens the Mantic page in the Claude marketplace and selects "Add to Claude", which opens in a new tab.